# With or without the Enterprise Admin Console: what differed in Claude Desktop v20.24353.0

Some third-party (3P) deployments of Claude Desktop use the Enterprise Admin Console and some do not. Four items in v20.24353.0 (2027-01-05) depended on that distinction.

## Deployments that use the console

*Variables under `env`.* Code sessions began to follow the variables saved under `env` in the console's Claude Code settings, specifically those that turn features off or set timeouts and size limits. Few of them apply over SSH and in WSL. Values saved earlier took effect with this update, which is why administrators were told to review them first.

*Claude in Chrome.* It began to run even where `isLocalDevMcpEnabled` is `false`. An organization that wants it to stay off turns off Claude in Chrome in the console.

## Deployments that do not use the console

*A help contact.* The setting `organizationHelpContact` names the person or team that users can ask for help. It was added only for deployments without the console. Its companion, `usageLimitRequestUrl`, carried no such condition and links to the organization's own page where users at a limit can ask for more. Every device needs the update before either setting enters a device profile.

*Connectors in the terminal.* Claude Code 2.1.359 in the terminal, on the same cloud account or gateway, received Claude Desktop's skills and plugins. Most remote connectors came along too, but only without the console. The opt-out lives in Claude Code's managed settings: `syncClaudeAiSkills` and `syncClaudeAiPlugins` set to `false`, and `disableClaudeAiConnectors` set to `true`. If these are the first managed settings, follow "Add a key to Claude Code managed settings" in the docs, because the addition can turn off other policies.